A developer adapting a report workflow for his firm wants to confirm which image files the company background pages use and how wide each should appear.

The initiating-coverage skill, in the equity-research plugin of Anthropic's financial-services repository, lists them in Task 5 (Report Assembly). For Company 101, the background section on pages 6-17, it inserts ten files from the `task4_charts/` folder:

```
chart_05_company_overview.png
chart_06_company_timeline.png
chart_07_org_structure.png
chart_08_product_portfolio.png
chart_09_customer_segments.png
chart_10_market_size_evolution.png
chart_11_industry_trends.png
chart_15_TAM_sizing.png
chart_16_competitive_positioning.png
chart_17_market_share.png
```

Eight are inserted 6 inches wide. The exceptions are `chart_07_org_structure.png` and `chart_17_market_share.png`, which are 5 inches wide. The chart files are a required input from Task 4, and Task 5 must not begin without them.